Priya, a freelance web designer, installs Claude Code on a new laptop and opens her first session. A colleague had told her to run `/skill-doctor`, but the command isn't there, and she suspects a broken install.

A missing command at this point doesn't have to mean a bad install. Claude Code turns some features on through feature flags, which are switches it fetches from Anthropic, and `/skill-doctor` is one of the features that depend on them. In the first session after an install, such a flag-gated feature can be missing.

Priya exits and runs `claude` again on the same laptop. If her first session fetched the flags, Claude Code saved them on the machine, and the second session has the feature. Some sessions skip the fetch altogether, for example ones on a third-party provider such as Amazon Bedrock.